Hermoso Creators & Affiliates is a plugin listed in the Claude marketplace, at claude.com/marketplace/plugins/hermoso-creator-campaigns. Its listing describes its scope as influencer marketing, UGC (user-generated content) campaigns and affiliate programs. The plugin covers two ways of paying partners: creator campaigns, which pay creators for posts, and affiliate programs, which pay commission on sales.